**Token counts and Claude's watermark**

*Q: Watermark overhead: how many extra output tokens per response?*

Zero. Anthropic's text watermark, which text generated by supported Claude models carries, adds no tokens to the output, so you have no overhead to include when you estimate response lengths on the Claude API. It also inserts no hidden characters. A response holds no invisible marker appended to the end or tucked between words by the watermark. If you parse, store, or display Claude's text downstream, the watermark gives your code nothing extra to count, filter out, or escape. The support article "How Claude marks AI-generated content" shows which models and platforms carry the watermark.